Minutes after a deploy, every call from a hotel's review-reply tool begins to fail. The only edit was the model ID, from Claude Sonnet 5 to Claude Opus 5.6. The tool had always switched reasoning off with `thinking: {"type": "disabled"}`, and the Messages API now answers with a 400 error:

```text
"thinking.type.disabled" is not supported for this model. Use "thinking.type.adaptive" and to minimize thinking, set "output_config.effort" to "low".
```

Claude Opus 5.6 doesn't allow thinking to be disabled. The change breaks code coming from Claude Opus 5, 4.8, 4.7, 4.6, 4.5 or 4.1, or from Claude Sonnet 5. The message itself names the repair: change the type to `"adaptive"` (or drop the `thinking` field), and set `output_config.effort`, the setting that governs how much the model thinks, to `"low"` for minimal thinking.